**Q: What's Ember AI?**

A: Ember AI is the chat interface in Campfire's accounting platform, and it is powered by Claude. Campfire makes accounting software for high-growth tech companies. Anthropic's case study on the company lists three things that Ember AI enables. Users can query their financial data in natural language. They can get audit support. They can also run flux analyses, which examine how account figures fluctuate between periods, and Ember AI supplies detailed commentary with those analyses.